"Does not meet plant capability" gives an estimator nothing to act on. A finding such as "0.0005 in true position is below this plant's demonstrated capability on this process" does, because it names the requirement, the value and the limit it runs into. So every violated constraint found in the manufacturability check is reported one by one in that specific form, as Anthropic's Claude for Manufacturing plugin directs Claude in its customer-inquiry-intake skill.